**Q: Multi-cloud shop here. Where does Resumable Messages run, and where are the gaps?**

Resumable Messages (beta header `resumption-2026-10-08`) is in beta on all seven of these platforms:

- Claude API
- Claude Platform on AWS
- Amazon Bedrock
- Amazon Bedrock (bedrock-runtime)
- Claude Models on Google Cloud (Anthropic managed)
- Claude Models on Google Cloud (Google managed)
- Microsoft Foundry

The availability gaps are on the Bedrock side. Neither Bedrock option offers the feature in AWS GovCloud. On bedrock-runtime, resuming a turn works through InvokeModel only, so a workload that calls Claude through Converse has to switch to InvokeModel to use it.